**Customer-owned storage limits give no warning**

Customer-owned storage, the Enterprise Frontier Safeguards (EFS, beta) feature that keeps Sealed Safety Data in your own cloud account, comes with Anthropic limits on both the number of buckets and the number of workspaces. Going over either one is silent. Data doesn't arrive in your Google Cloud Storage bucket, and the Claude Console reports no error. If you want more than one bucket or many workspaces, speak with your Anthropic account team before selecting or attaching.